For a command-line pair-programming helper, a developer wants one function that takes a user's line and returns a plain string, through sessions that run very long.

Compaction on the Claude API suits this. It is a beta for Fable / Mythos 5/5.1/5.2, Opus 4.6+, and Sonnet 4.6+ that summarizes earlier context server-side when input tokens reach the trigger (default 150K). The loop in the TypeScript SDK:

```typescript
import Anthropic from "@anthropic-ai/sdk";

const client = new Anthropic();
const messages: Anthropic.Beta.BetaMessageParam[] = [];

async function chat(userMessage: string): Promise<string> {
  messages.push({ role: "user", content: userMessage });

  const response = await client.beta.messages.create({
    betas: ["compact-2026-01-12"],
    model: "claude-opus-5-6",
    max_tokens: 16000,
    messages,
    context_management: {
      edits: [{ type: "compact_20260112" }],
    },
  });

  messages.push({ role: "assistant", content: response.content });

  const textBlock = response.content.find(
    (b): b is Anthropic.Beta.BetaTextBlock => b.type === "text",
  );
  return textBlock?.text ?? "";
}
```

The history receives the full `response.content`, preserving any `compaction` block for later requests. The caller gets the first text block's text, or an empty string when none exists.